One employee works in Claude Code from the CLI, another asks Claude Tag a question in Slack, and a third uses claude.ai on a phone. If they share a Claude Enterprise organization, their conversations go to the same AI security server for a verdict, as do conversations in Cowork, Claude for Microsoft 365, Claude in Chrome and the other Claude products. One Inference hook governs them all, though the beta file checks have narrower coverage.